**We already have a backlog, user stories and refinement meetings. I've run that process for years, so what would writing an intent.md with Claude actually fix?**

It fixes the distance between the idea and what engineers receive. In a traditional software development lifecycle, an idea moves through backlog entries, user stories, story points and refinement meetings before anyone can act, and ownership changes at every handoff. Engineering ends up with something several steps away from the originator's meaning.

Under Anthropic's AI-native SDLC playbook, the originator brainstorms with Claude and records the result as intent.md, a Markdown proto-spec in their own terms. They no longer have to persuade someone on the product team to write it up with them or for them. Processes that repeat get encoded as skills.